# Decision guide: depth, scope, and cost in Claude Security plugin scans

A codebase scan with the Claude Security plugin in Claude Code can consume many tokens. Three things drive the cost up: the size of the repository, the *scan effort* (how deep the scan goes), and the model. Find your situation below.

**You want a quick first look.** Choose `low`. On a codebase scan, it leaves out the architecture map.

**You have no special requirement.** Stay with `medium`, the default.

**You want the same code searched harder.** Choose `high`, which does everything `medium` does and then hunts further for vulnerabilities in that code.

Whichever level you pick, findings pass through the same independent verification, so `low` findings are not checked less than `high` ones.

**Your repository is large.** Work through it one area at a time. The plugin offers focused scopes, for example your API layer or your authentication code, and sizes the run to your choice. The coverage section of the report tells you what was examined and what wasn't, and you can scan another area whenever you like.

**A large-repository scan turned up less than you expected.** Use `high`, repeat the scan, or combine the two. Either step can report findings that a single `medium` run misses.

**You need to spend less.** Narrow the area, drop to `low`, or change your session's model with `/model` before the scan starts.

**You're scanning changes and want more than `high` offers.** Swap the scan effort for a flag:

```text
/claude-security scan my branch --change-scan-effort high
```

More agents read the change than at `high`, the run takes longer and costs several times as much, and the report adds vulnerabilities older than the change.